The tool search tool in the Claude API is a server-side tool run by Anthropic. The tool definitions in a request are searched in memory per call, and nothing is stored after the response. The tool is eligible for zero data retention, with restrictions that apply to Covered Models. It is not HIPAA eligible. These terms cover `/v1/messages` with the `tool_search` tool.